# Code review: a Claude Approvals rule placed in the wrong policy file

A developer proposes this addition to the `.claude/approvals.yml` of one repository. The repository's Claude Approvals policy reuses earlier approvals, and the company also keeps an organization policy in its `claude-config` repository.

```yaml
# in .claude/approvals.yml, under rules
  - purpose: "Earlier approvals stop counting when a push adds a change to these files."
    paths: ["**/.claude/**", "REVIEW.md", "**/CODEOWNERS", "**/.gitmodules", "**/.gitattributes"]
    nested: inherit
    verdict: { claude: comments, seats: 1 }
```

**What is right.** With reuse on, an approval can keep counting after a later push edits a protected file, one that controls how pull requests get reviewed. A root-level rule that omits `reuse` stops this, and `nested: inherit` extends it under subdirectory policy files. It takes effect only when its policy is enforced.

**Blocking: move it.** Because an organization policy exists, this rule should go there. In a repository's file it can displace a stricter organization rule. Keep `nested: inherit` and convert the patterns to `org:` form, such as `"org:*/REVIEW.md"`.

**Check the intent of the verdict.** `claude: comments` means that Claude withholds approval from any pull request touching these paths. That does not guarantee an independent reviewer, since the author by themselves can meet `seats: 1` unless this rule excludes authors with `"!pr/authors"`.

**Gaps in coverage.** The pattern `"**/.claude/**"` handles the whole `.claude` folder, of which only policy files and `.claude/classifiers/` are on the built-in protected list. The `.github` folder, `CLAUDE.md`, `AGENTS.md`, and `.mcp.json` aren't on that list either, and protection for them shouldn't be relied on. Add a rule for whichever of them the team cares about.